# Troubleshooting: Claude answers without the Claude Science plugins

**Symptom.** Claude Science (beta) is turned on in Claude, but a reply doesn't use its plugins.

**Background.** Claude decides when to use the plugins. Certain kinds of chats and one setting can also get in the way.

**Fix 1: Ask for it by name.** Put the name in your message, as in "Use Claude Science to compare these two groups." If you added the **Claude Science** plugin, make the request in a new chat. Select **+** in the message box, and if **Science** is listed, choose it before sending your first message.

**Fix 2: Leave Incognito.** Claude can't create files or run code in an Incognito chat. Start a new chat that isn't Incognito. Take the same step if Claude tells you that some of Claude Science isn't available in the chat.

**Fix 3: Check the project.** In the new version of projects (beta), shared projects don't support Claude Science yet. Move to a project that's private to you, or start a new chat outside the project. A related limit affects website and database lookups: if one fails in the new version of projects, such as a lookup that needs your saved API key, start a new chat outside the project.

**Fix 4: Check the file setting.** On a Pro, Max, or Ultra plan, open **Settings > Capabilities** and confirm that **Create and edit files** is on. Some accounts label it **Code execution and file creation**. On Team and Enterprise plans, this setting is controlled by an Owner, so ask one to check it.